# Four wrong assumptions about class-based schemas in Claude structured outputs

Structured outputs constrains Claude's response to a JSON schema, which the Java and PHP SDKs can build from classes. These beliefs about that process are incorrect.

**"`required = false` makes a Java property optional."** The Claude Java SDK disregards the `false` in `@JsonProperty(required = false)`. In a class-derived Java schema, all properties are marked as required.

**"PHP treats required fields the same way."** The Claude PHP SDK decides by nullability. A property typed `?type`, such as `public ?string $subtitle;`, turns into an optional field, whereas a non-nullable one such as `public string $title;` is required.

**"A Java superclass shows up as its own object."** Inheritance flattens the output. Take these classes:

```java
static class Base {
    public String a;
}

static class Derived extends Base {
    public String b;
}
```

A schema derived from `Derived` leads to JSON like `{"a": "hello", "b": "world"}`, with both properties at the same level.

**"Passing local validation means the API will accept the schema."** Local validation is the check that the Java SDK's `outputConfig(Class<T>)` method runs without sending a request. For constraints, it verifies that no unsupported keyword is present and leaves the values unexamined. The API validates the schema again on receipt, so a `"format"` set to an unsupported value might clear the local check and still come back as a remote error.